Python SDK code for thinking titles, the beta status lines Claude streams while thinking, goes through the `beta` namespace of `anthropic.Anthropic()`. The header name is passed in `betas`, and the display value goes in `thinking`. Each `"thinking"` event exposes title text as `event.thinking`, and each `"text"` event exposes answer text as `event.text`.

```python
client = anthropic.Anthropic()

with client.beta.messages.stream(
    model="claude-opus-5-6",
    max_tokens=16000,
    betas=["thinking-display-titles-2026-12-01"],
    thinking={"type": "adaptive", "display": "titles"},
    messages=[{"role": "user", "content": "Design a backup schedule for three servers."}],
) as stream:
    for event in stream:
        match event.type:
            case "thinking":
                print(event.thinking, end="", flush=True)
            case "text":
                print(event.text, end="", flush=True)
```